Priya runs a four-person logistics startup and already uses a chat assistant to summarize supplier emails. Even so, she still has to decide every next step herself and type every instruction. She wonders whether any software could carry a process forward on its own while she checks the results.

Anthropic's article "Building AI agents for startups," published on November 3, 2025 under its Claude Platform product, draws exactly this distinction. It argues that traditional AI tools require constant human direction to translate information into action, whereas AI agents can manage business processes autonomously. The autonomy it describes comes with human-in-the-loop oversight, meaning a person stays involved in supervising the work. For Priya, the difference is between steering each step and overseeing a process that runs. Anthropic calls this shift transformative for resource-constrained startups.